After pointing a beekeeping advice app at `claude-sonnet-5-6`, its developer writes a small patch that strips fields out of outgoing requests. The app's own code never set those fields. They come from the framework that sits between the app and the Claude API, which hasn't been updated in months.

The patch treats a symptom. Some frameworks and gateways adapt each request according to the model ID. A release that doesn't recognize the new ID might send settings that Claude Sonnet 5.6 rejects. On this model, a request that sets `temperature`, `top_p` or `top_k`, sets a thinking budget, or turns thinking off can return a 400 error.

The fix is to upgrade the framework to a release that recognizes the Claude Sonnet 5.6 ID. The same check applies to any gateway in the path that tailors requests by model ID.